A five-person research lab set up its LLM gateway by hand inside Claude Desktop. The lab manager wants the model provider's vetting of Claude's actions switched off for now. She finds a toggle that already looks off and is unsure whether anything is left to do.

The toggle is **Server-side Auto mode checks**, under **Connection** in Claude Desktop's in-app configuration window. To turn the setting off where the toggle already shows off, she turns it on and then off.

Next comes saving. On a device that takes its settings from the window, she clicks **Apply Changes** and **Save & Restart**. To produce a profile to deploy, she uses the **Export** menu.

With the setting off, Claude Code's built-in safety check reviews Auto mode's actions. That check ends for all organizations on February 16, 2027, so the setting should stay off only until the gateway meets the requirements.